**Porting a computer use executor to the browser**

Developers who have already written batch handling for Claude's computer use tool can reuse most of it for browser use (`browser_toolset_20260801`), including one `tool_result` per `tool_use` in the next `user` message. Two things change. The halt text for skipped calls becomes `Not executed: an earlier action in this turn failed.`, and successful results hold different content. Most members may append a `browser_state` block to their text or image. Opening, switching, closing or listing tabs must instead return that block alone, which applies to `new_tab`, `switch_tab`, `close_tab` and `list_tabs`.